**An agent halts partway through a review and needs something back**

Partway through a code review, an agent in the Claude Managed Agents beta (`managed-agents-2026-04-01`) may be unable to continue without input. It might want a decision on a tool call that paused for approval, or it might want the output of a custom tool that only the client executes. A cURL client supplies the decision as a `user.tool_confirmation` event and the output as a `user.custom_tool_result` event. The signal covering both situations is `requires_action`. It should never be read as completion, because the work is unfinished and the session is waiting for the client's event.